**What does the word "qualified" mean in the zero data retention status of Claude's cache diagnostics? And does that status extend to HIPAA?**

Cache diagnostics, meaning calls to `/v1/messages` that carry a `diagnostics` object to find out why a prompt cache missed, is zero data retention (ZDR) eligible with two qualifications. First, restrictions apply to Covered Models. Second, something is kept for a short time: a fingerprint of cryptographic hashes and token-count estimates, retained briefly so that your next request can be compared against it. Your prompts and Claude's outputs themselves are not stored.

HIPAA is a separate status, and there the answer is no. Cache diagnostics is not HIPAA eligible, whatever its ZDR standing.